The admin screen of a real-estate listings site is supposed to show how many message batches the team has submitted to the Claude API. It reports exactly 20, week after week. The code makes one list call with `limit: 20` and counts what comes back.

List methods in the Claude API are paginated: results arrive one page at a time, so that single call covers only the first page. The Anthropic TypeScript SDK offers auto-pagination for this. Iterating over the list call with `for await ... of` walks through items across all pages, and the SDK fetches more pages as needed.

```typescript
const client = new Anthropic();

let total = 0;
for await (const messageBatch of client.messages.batches.list({ limit: 20 })) {
  total += 1;
}
console.log(total);
```

The loop body runs once per batch, and the developer writes no code to request further pages.